Zanele's messaging app turns every link into a preview card with a title and thumbnail, and it shortens long addresses. She is adding Model Context Protocol (MCP) client support and planned to reuse that component when a server asks a user to visit a page.

Such a request is URL mode elicitation, and MCP version 2026-07-28 rules out the preview card. When handling one, a client MUST NOT automatically pre-fetch the URL or any of its metadata, so loading a title or thumbnail ahead of time is not permitted. The client MUST show the full URL for the user to examine before consent, which excludes a shortened display. It also MUST NOT open the URL without the user's explicit consent.

Zanele builds a separate dialog that makes no request to the address, prints it completely, and opens it only after the user agrees.